An editor on a sell-side research desk receives two summaries of the same company, one for analysts and one for the sales team. She wonders whether the sales version could use a softer disclaimer, printed once at the end.

Under the tear-sheet skill in the S&P Global plugin, in Anthropic's anthropics/financial-services GitHub repository, it could not. The attribution and disclaimer belong in the actual document footer, repeated on every page, and not in inline body text. The footer is exactly two lines:

```
Data: S&P Capital IQ via Kensho | Analysis: AI-generated | [Month Day, Year]
For informational purposes only. Not investment advice.
```

The style is centered, 7pt italic, in #666666. The wording must be identical across all audience types for the same company, and the footer is required on every tear sheet and every page.